**Worked example: certificates for the MCP tunnel proxy on macOS or Linux**

MCP tunnels on Claude Platform (research preview) use a proxy container in front of a private MCP server. That proxy terminates inner TLS with a server certificate signed by a certificate authority (CA) under the developer's control. This example produces both certificates for a local Docker Compose test, starting inside the `mcp-tunnel` directory with `TUNNEL_DOMAIN` set to the tunnel's domain.

The CA comes first. It is an RSA 2048 certificate named `mcp-tunnel-ca`, valid for 3650 days:

```bash
openssl req -x509 -newkey rsa:2048 -nodes \
  -keyout data/ca.key -out data/ca.crt \
  -days 3650 -subj "/CN=mcp-tunnel-ca" \
  -addext "basicConstraints=critical,CA:TRUE" \
  -addext "keyUsage=critical,keyCertSign,cRLSign" \
  -addext "subjectKeyIdentifier=hash"
```

Next is the server certificate. An extension file lists the tunnel domain and its wildcard, and the CA signs the request for 90 days:

```bash
cat > data/tls.ext <<EOF
subjectAltName = DNS:${TUNNEL_DOMAIN},DNS:*.${TUNNEL_DOMAIN}
authorityKeyIdentifier = keyid,issuer
extendedKeyUsage = serverAuth
EOF

openssl req -newkey rsa:2048 -nodes \
  -keyout data/tls.key -out /tmp/server.csr \
  -subj "/CN=${TUNNEL_DOMAIN}"
openssl x509 -req -in /tmp/server.csr \
  -CA data/ca.crt -CAkey data/ca.key -CAcreateserial \
  -out data/tls.crt -days 90 -extfile data/tls.ext

chmod 644 data/tls.key
```

For a domain such as `abcd1234.tunnel.anthropic.com`, the common name is that domain, and the alternative names are that domain and `*.abcd1234.tunnel.anthropic.com`. The closing `chmod` belongs to the macOS and Linux steps.

The files then go to different places. The proxy uses `data/tls.crt` and `data/tls.key`. The Claude Console receives `data/ca.crt`: on the tunnel detail page, click **Add certificate** and upload the file or paste its contents. After that, the **Needs certificate** badge beside the tunnel's name disappears.